`archived_at` is a field on each agent that the beta List Agents endpoint for Claude Managed Agents on Amazon Bedrock returns. It is either a date-time string giving the moment the agent was archived, or null when the agent is not archived. Archived agents appear in the list only when the request sets `include_archived` to true. An agent that is not archived shows:

```json
"archived_at": null
```